**Visual and interactive content in the Claude apps**

Visual and interactive content is the set of non-text responses that Claude can give in the Claude apps when they are clearer than plain text. It comes in three kinds. Data display widgets show real-world data, namely weather and recipes. Custom visuals, such as a diagram or an interactive chart, are built by Claude for the specific question; they are in beta. Interactive inputs are structured questions that the user answers by clicking or tapping instead of typing. A visual can replace a text answer or appear alongside it. The widgets need web search enabled, and both they and custom visuals are limited to web and desktop.